A mobile developer asks Claude Code for a status page on her app's rewrite for the first time. She has set nothing up and wonders how it will know which repository and which pull requests belong to the project.

The project-artifact skill, from the anthropics/claude-plugins-official repository, tells Claude to pull PR state live every time, using the repos, author and branch prefix stored in the project's config. Her first build has no config yet, so the skill names three starting values: the repo of the current working directory, the current `gh` (GitHub CLI) user as the author, and whatever branch prefix the project's branches actually use. Those values are recorded in the config afterwards. When she asks for a refresh in a later session, they come from the config, and the PR state itself is fetched live again.